**What does "The block is bound to a different conversation" mean in a Claude API 400?**

*My agent got a 400 partway through a long session. I never touched the thinking block itself, so why is its signature invalid?*

You hit the preserved thinking check, also called the history-editing check. Models such as Claude Opus 5.6 and Claude Fable 5.2 tie each thinking block to the conversation that produced it. The message reads:

```
messages.N.content.M: Invalid `signature` in `thinking` block. The block is bound to a different conversation. Remove the block, or set `thinking.block_binding.prefix_mismatch_behavior` to "drop_block".
```

The block can be intact and still fail. Something around it changed after it was generated: the system prompt, the tool list, or an earlier message. Compare those three against what you sent when the block was produced.